**Q: I assume setting my Claude Code cloud environment's network access to None cuts off GitHub and my MCP connectors too. Right?**

No. At **None**, **Limited**, and **Full** alike, a Claude Code cloud session can still reach GitHub, because that traffic uses a separate proxy. MCP connectors that you enable in your own environments also keep working, since their traffic travels through Anthropic's servers. Neither path goes through the session's network allowlist. To limit which tools Claude can reach, turn off the connectors you don't need.

Organization-shared environments differ for connectors. In one set to **None**, or ever saved at **Limited** with **Allow package managers** cleared, sessions can start without the connectors whose hosts aren't listed in **Allowed domains**.